A developer who has data or tools to expose to AI applications over the Model Context Protocol (MCP) creates an MCP server. A developer on the other end, whose application needs to connect to such servers, builds an MCP client. The direction of the need settles the choice: exposing data and tools calls for a server, and connecting to servers calls for a client.